**Why a memory store list page stops at 20 items**

If a list call against the Claude API's beta memory store endpoints never returns more than 20 entries on a page, check how the request asks for content. Twenty per page is the maximum whenever the list uses the `full` view. The setting comes from the optional `view` query parameter, which determines whether `content` appears on each `memory` or `memory_version`, and which is `basic` by default for lists.